The Check server for Claude, which connects to the Check Payroll API, comes with three provisions for testing and for limiting access. A separate sandbox endpoint is available for safe testing. The server supports a read-only mode. It also supports per-toolset filtering, meaning access can be scoped by toolset among the 18+ toolsets that its Claude marketplace listing counts.